A larger Claude model at reduced effort deserves a slot among the candidates in any cost-driven model choice. Each candidate is priced in cost per completed task on the application's own traffic, because a per-token price list does not predict how the candidates rank. Anthropic's runs on one coding subset illustrate the point: a model whose token prices were twice those of the tier below, set to `low` effort, matched that lower model at its default effort for about 7% more per solved task.